**Q: My manager asked what we'd actually gain from hooking Zoom whiteboards up to Claude. What benefit is claimed?**

The claim comes from the Claude marketplace listing for the plugin Zoom Whiteboard for Claude. It says: "Streamline your workflow by turning Claude's insights and diagrams into visual whiteboards in Zoom, keeping your team aligned and productive." Put plainly, the listing says that what Claude produces in a conversation, whether insights or diagrams, can become a visual whiteboard in Zoom. The benefits it names are a streamlined workflow and a team that stays aligned and productive. When you pass this on to your manager, present it as the listing's own description of what the plugin offers.